A warm prompt cache and valid thinking blocks come from one habit on Claude Mythos 5.2: adding to the conversation without rewriting what was already sent. Applications that assemble the `messages` array in their own code should confirm that they follow it. The check is the test for edited earlier turns, pointed at `claude-mythos-5-2`. Every `prefix_binding_mismatch` entry that the test reports needs a fix, and the history should stay append-only afterward.